**Briefing: Claude Opus 4.7 joins the fast mode research preview**

Anthropic's changelog entry of May 12, 2026, titled "Fast mode now supports Claude Opus 4.7", announced that fast mode had gained support for another model. The entry carried a Beta label, listed API as the account type it applied to, and was filed under the Engineering department.

**What fast mode is.** Fast mode is a research preview from Anthropic. It generates output much faster, and it does so at premium pricing, so a developer who turns it on pays a premium in exchange for quicker output.

**What changed.** Fast mode was already offered on Claude Opus 4.6. With the May 12 announcement, the research preview also ran on Claude Opus 4.7.

**What stayed the same.** Anthropic stated that three terms carried over from fast mode on Claude Opus 4.6 to fast mode on Claude Opus 4.7: the pricing, the rate limits, and the access. A team that already knew what fast mode cost on Opus 4.6, and what limits applied to it, could expect matching terms on Opus 4.7 as of that date.

**Who could use it.** At the time of the announcement, access to fast mode on Claude Opus 4.7 was by waitlist, the same arrangement that applied on Claude Opus 4.6.